# Anatomy of a browser toolset entry

The JSON below is one element of the `tools` array in a Claude Messages API request.

```json
{
  "type": "browser_toolset_20260801",
  "configs": {
    "javascript_exec": { "enabled": true }
  },
  "cache_control": { "type": "ephemeral" }
}
```

**`type`.** This value makes the entry a client toolset: a single declaration that brings in a fixed group of member tools. Anthropic writes each member's name, description and input schema, and your application carries out every call Claude makes. The computer use tool works the same way under `computer_toolset_20260801`.

**The missing `name`.** Its absence is deliberate. The date in `type` already pins the member names, so the entry takes no `name`. The member list grows only when Anthropic publishes a new dated `type`.

**`configs`.** Each key is a member name. Here `javascript_exec` is switched on. Members that are not mentioned stay at their defaults, and writing `{}` or repeating the default value for a member has exactly the same effect as leaving it out. Setting a member to disabled takes it out of the tools Claude receives. Claude might still name a disabled member, and the right reply in that case is an error `tool_result`.

**`cache_control`.** The prompt-cache marker sits at the top level of the entry. It never goes inside a member's settings.

Both `configs` and `cache_control` are optional. The third optional field, not used above, is `allowed_callers`, and on a client toolset its only accepted value is `["direct"]`.